**Pacing a bulk change across many plugins**

Promoting new versions for 90 plugins within a single minute exceeds what one Claude Enterprise organization is allowed, since the Plugins API caps writes at 60 requests per minute per organization. Served-version changes draw on that budget together with plugin and version creation, deletions, installation-setting changes (both setting and removing), and marketplace updates. A release job that uploads a version and then separately changes the served version spends two writes from this write limit.